`$.prompt.submit`, `$.command.run` and `$.agent.spawn` are mods API calls that a `claude -p` run or an Agent SDK session can refuse when a Claude Code mod makes them. Each reports the refusal in its usual form, carrying the run's reason. `$.prompt.submit` resolves with `{ drop: '<reason>' }`, for example `{ drop: 'the run reached its --max-turns limit' }`. `$.command.run` rejects with an error whose message ends with the reason. `$.agent.spawn` resolves with `{ deny: '<reason>' }` and starts no subagent. The reason text determines what to do next.